# Forum thread: "My paused thread won't continue"

**Question.** I use Resumable Messages (beta) on a message thread. A response paused, and I sent a continue request with empty `messages` and got a 400 with `resumption_token_required`. I then found the token in my logs, but now I get `resumption_token_unusable`. What's left?

**Answer.** Your first error came from leaving out the token. A continue request from a paused response needs it when `messages` is empty. Any tokenless request whose `messages` ends in a server tool call, a server tool result or an incomplete `thinking` block gets that code too.

The second error has three possible causes: the token expired, your request is outside the token's scope, or the API can't use the token. Only the scope problem is fixed by resending, from inside the scope. Otherwise you go on without a token:

1. **Retry** an earlier resuming request with its own token and blocks, if that token hasn't expired. Throw away the later responses, and expect that server tools can run again.
2. **Start again** with no token and without the turn's blocks, and clear the turn's output from your display.
3. **Ask Claude to continue** by preparing the turn and sending a `user` message after the complete blocks.

On a thread, put the full conversation in a new create request unless all you add is a `user` message. If that request returns `thread_not_found`, send the full conversation in a new create request after all. A full context window calls for shortening the conversation and starting again. Turns that stopped with `end_turn` or `tool_use` follow different steps.